**Building a document conversion tool in three requests**

Suppose you want Claude Code to build a tool that converts documents. Your opening request is not for code: you have Claude look at the tool examples and helper functions that already exist. A second request asks it to plan out the steps of the implementation. Only the third asks for the code itself. These three requests are an instance of Claude Code's planning-first workflow, an approach suited to complex features.